# Troubleshooting identifiers when downloading skill version content (Claude API, beta)

These checks apply to the beta Download Skill Version Content endpoint of the Claude API, which returns a skill version as a zip archive. Compare your call with this baseline request:

```bash
curl https://api.anthropic.com/v1/skills/$SKILL_ID/versions/$VERSION/content \
    -H 'anthropic-version: 2026-10-21' \
    -H "Authorization: Bearer $ANTHROPIC_API_KEY"
```

**You have a long number such as `1759178010641129` and are unsure whether it works as `$VERSION`.**
That value is a Unix epoch timestamp. Timestamps are the way to address a version when the request carries the `skills-2025-10-02` beta header. The baseline request has no beta header, so `$VERSION` there should hold the version ID.

**You added the `skills-2025-10-02` beta header and left `$VERSION` unchanged.**
The header changes what the `version` path parameter means. With it, supply the version's timestamp in place of the version ID. The same mismatch arises in the other direction if you remove the header and keep passing a timestamp.

**Your own validation rejects a skill ID before the request is sent.**
Look for a pattern match or a length limit on the value that fills `skill_id`. The ID uniquely identifies a skill, but neither its format nor its length is fixed, and both may change over time. Loosen the check and forward the string unaltered.

**You are unsure about the authentication header.**
On `api.anthropic.com` the baseline sends the API key after the word `Bearer` in the `Authorization` header.